"Confirm Event/State Handling" is step 4 of the Meeting SDK Web runbook in the partner-built Zoom plugin for Claude, and it has three items. Meeting and session state changes should be correlated with participant identity and role. Reconnect and waiting-room transitions should be handled explicitly. Callback, promise and event handlers should be kept idempotent, meaning that running one again has no additional effect, so that duplicate actions are avoided.